Chain 5 in the Claude for Manufacturing plugin produces two command-center pages from one run. The Quality page takes the corrective action record, and the Supply Chain page takes the supplier signal. The plugin's `command-center.md` file specifies that these are separate artifacts with separate audiences, not one page with two sections.